Three designers start on Monday at a marketing agency, and the office manager, Priya, has to get them into the company's spending system and sort them into the right group with a budget. The agency uses Pliant, a corporate card and spend management platform. The Pliant connector for Claude has a feature area called Members and teams, described in the Claude marketplace listing as "Invite and update members, organize teams and budgets." Priya can invite the three newcomers, update an existing colleague's member record, and arrange teams and budgets directly in Claude. Two conditions apply to this work. She acts within her existing Pliant permissions, and each of these is a change, which the listing says requires her approval.